**Google Cloud versus AWS: placing the workspace, project and region**

Google Cloud (Anthropic managed) and Claude Platform on AWS put identifiers in different places in their Create Session examples for Claude Managed Agents (beta). Google Cloud writes the project ID, the `global` location and the workspace ID into the URL path, and its example sends no `anthropic-workspace-id` header. AWS writes the region into the hostname and passes the workspace ID as a header.

```
# Google Cloud path
/v1/projects/$ANTHROPIC_GOOGLE_CLOUD_PROJECT/locations/global/workspaces/$ANTHROPIC_GOOGLE_CLOUD_WORKSPACE_ID/invoke/v1/sessions
# AWS header
anthropic-workspace-id: $ANTHROPIC_AWS_WORKSPACE_ID
```